An associate advisor in her first month has been asked to get ready for quarterly client reviews, and she wants to know the order in which a prep document presents things so that she can find what she needs quickly.

The fictional Miller sample in Anthropic's Claude for Financial Advisors plugin shows the layout that the `/pre-meeting` skill produces. It opens with two unnumbered parts: an Executive Summary of the household's position and the likely meeting topics, and a Data Note on sources and dates. Numbered sections follow, beginning with these five:

1. Client Snapshot
2. Relationship Signals
3. Since We Last Met
4. Portfolio Review
5. Planning Opportunities

For a short overview she reads the Executive Summary, and for unfinished tasks she turns to section 3. The sample is stored at `skills/onboarding/references/miller-demo.md`.